**Q: Surely a one-word "hello" smoke test doesn't count as traffic? Our deploy pipeline pings every Claude workspace, including a linked one whose customer key isn't attached yet.**

It counts. A linked workspace is tied to one customer's user profile, and if that customer uses a key with Enterprise Frontier Safeguards (EFS), you should send no request through the workspace until the key is attached. Test requests are included in that rule, however small they are.

Take that workspace out of the pipeline's ping list, attach the customer's key, and only then add the workspace back. The restriction is conditional on the customer using a key, so check that for each linked workspace before automated checks reach it.